`plugin_marketplace` is the `type` of a marketplace object in the Claude Enterprise Plugins API, and its `id` begins with `marketplace_`, as in `marketplace_01VbNcMxZaSdFgHjKlQwErTy`. The `name`, for example `engineering-tools`, stays fixed for the marketplace's whole lifetime. The `owner` field uses the same shape as the owner on a plugin, such as `{"type": "organization"}`. The `source` field is one of `manual`, `github`, `gitlab` or `public_git`.